Code review at a drone mapping company turns up a prototype that accepts any incoming request, searches the raw body for a keyword and replies "ok" whenever it finishes. It is meant to decide which employee prompts Claude may answer in the company's Claude Enterprise organization.

That service is the AI security server for Inference hooks, and building it involves four areas. The request and verdict schemas come first: Anthropic's HTTPS `POST` carries the conversation transcript, and the verdict is `allow` or `deny`, with a `deny_reason` field whose text the blocked user sees. Signature verification is next: once the organization generates its signing secret, each request is signed according to the Standard Webhooks specification, so the server can verify that it came from Anthropic. Operational semantics include answering within the verdict timeout, 5 seconds by default. Integration patterns for the server are the fourth area.